Decision guide: credentials and endpoints for service account workspaces in the Claude API

The Claude API's beta API reference groups three operations under service account Workspaces. They add a workspace to a service account, list the workspaces for a service account, and remove a workspace from a service account. The questions below settle which credential to bring, using removal as the example.

Is an Admin API key the credential you hold? It will not work here. Admin API keys are not accepted by the add, list or remove operation.

What is accepted, then? An OAuth access token with the `org:admin` scope, which all three operations require.

Where does that token come from? There are two routes. You can log in with `ant auth login --scope org:admin`, or the token can come from a workload identity federation rule. Workload identity federation is abbreviated WIF, and the related guide is titled "Manage WIF with the Admin API". Either route satisfies the requirement, provided the token has the `org:admin` scope.

Do you want to take a workspace away from a service account? Use Remove Workspace From Service Account:

```
DELETE /v1/organizations/service_accounts/{service_account_id}/workspaces/{workspace_id}
```

Two values go into that path: `{service_account_id}` for the service account and `{workspace_id}` for the workspace to remove. Of the three operations, removal is the only one whose path includes a workspace ID.